**Q: This is confusing: I caught a `ResultError` from the Python Agent SDK and its `subtype` says `"success"`. How can an error be a success?**

A failed final request looks exactly like that: `subtype` is `"success"` and the cause is in `terminal_reason`, such as `"api_error"` for an API error. An `error_*` subtype, such as `"error_max_turns"`, is what you get when the run hits a limit you set, such as `max_turns` or `max_budget_usd`.

One other case usually has `subtype` `"success"` as well: a declined response, marked by `data["stop_reason"]` equal to `"refusal"`. Its `terminal_reason` can also read `"api_error"`, so check `data["stop_reason"]` first, then `terminal_reason`, then `subtype`. `ResultError` is raised when a run ends with an error result message and requires Python Agent SDK 0.2.140 or later.